**`_meta.io.modelcontextprotocol/clientCapabilities`**

`_meta.io.modelcontextprotocol/clientCapabilities` is where a Model Context Protocol (MCP) client declares its capabilities in version `2026-07-28`. Capabilities are the features that a party supports, and elicitation handling is an example on the client side. The client includes them on every request. This is the client's part of capability negotiation, in which both client and server must respect the declared capabilities throughout the interaction.